**I've got a downloaded eligibility list file and I'm not sure it arrived intact. How do I verify it?**

Use the `file` object that the Claude API returns with each eligibility list version from the beta endpoint `GET /v1/user_profiles/eligibility_lists`. Its type is `BetaEligibilityListFile`, and it exists for checking a downloaded copy.

```json
"file": {
  "sha256": "9f86d081884c7d659a2feaa0c55ad015a3bf4f1b2b0b822cd15d6c15b0f00a08",
  "size_bytes": 5641440
}
```

`size_bytes` is the file's length in bytes, and `sha256` is the SHA-256 of the file's bytes, written as 64 lowercase hexadecimal characters. Measure your copy's length, compute its SHA-256, and compare both with the values for the version you downloaded. Only platforms that Anthropic has approved can call the endpoint.